**Two sign-in flows for a Claude Desktop bootstrap server**

A user's sign-in for a bootstrap server (the organization's HTTPS endpoint for per-user configuration) can go one of two ways. With no identity provider configured, the sign-in relies on a device code at the bootstrap server's own origin. With an OpenID Connect provider configured, the user completes a browser sign-in and Claude Desktop presents that token to the server as a Bearer token. Choosing the second flow means describing the provider in the `bootstrapOidc` object, which Claude Desktop has supported since 1.10628.0 in MDM profiles and the local configuration file.